The `cold-start-interview` skill in Anthropic's `ai-governance-legal` plugin works with two different `CLAUDE.md` files. The first is a template that it uses as the section scaffold, and the second is the completed practice profile, which it writes to the config path, creating parent directories as needed. The template path is shown first below, followed by the config path:

```
${CLAUDE_PLUGIN_ROOT}/CLAUDE.md
~/.claude/plugins/config/claude-for-legal/ai-governance-legal/CLAUDE.md
```